**`cargo run --` for the Rust MCP client**

`cargo run --` launches the Rust client from the Model Context Protocol (MCP) "Build an MCP client" tutorial. Whatever follows the double dash is the command normally used to start the MCP server, whether that server is a Python script, a Node.js build or an executable binary. Running bare `cargo run`, with no server command, makes the client print its usage message and exit.

```bash
# Python server
cargo run -- python path/to/server.py

# Node.js server
cargo run -- node path/to/build/index.js

# Executable server
cargo run -- path/to/server-binary
```